**The Shape of a Prompt Evaluation Pipeline**

An evaluation pipeline, or eval pipeline, measures how well a prompt works by running it against a dataset of test cases. Each test case goes through the same four steps. The pipeline merges the test case with the prompt template, sends the merged prompt to Claude, receives the output, and passes that output to a grader, which is the component that assigns a score.

The Claude Academy course "Building with the Claude API" implements this flow in Python with three functions, each of which has one responsibility:

- `run_prompt` handles an individual prompt. It fills the template with one test case and returns Claude's answer.
- `run_test_case` runs a single test case and grades the result.
- `run_eval` coordinates the whole evaluation across the dataset.

In the first version of the pipeline the grader does not exist yet. Inside `run_test_case`, its place is held by two lines:

```python
# TODO - Grading
score = 10
```

A fixed score lets the builder confirm that data flows from the dataset through Claude and into the results before any grading work begins. It says nothing about quality, however. Until real evaluation logic replaces the hardcoded 10, the scores are not meaningful measures of Claude's performance.

Although the structure looks small, it is the foundation of most AI evaluation systems and accounts for the majority of what an eval pipeline does. The complexity arrives in the details: better prompts, sophisticated grading and performance optimizations.